**Q: My understanding is that what I can do with the BWG Global Research plugin in Claude depends on my BWG subscription. Is that right?**

That's right. BWG Global Research's Claude Marketplace listing names three things a user can do with the plugin, and it makes them conditional on subscription entitlements. A user can search BWG's Library of research, can gain access to BWG's upcoming research schedule, and can get added to upcoming forums. So the plugin covers finding existing research, seeing what is planned and signing up for forums, in each case based on the entitlements that come with the subscription.